The guideline-generation skill, included in the Claude marketplace plugin Brand Voice, generates, creates or builds brand voice guidelines from source materials. Its description says that it should be used when the user asks to "generate brand guidelines", "create a style guide" or "extract brand voice". The plugin's other two skills are discover-brand and brand-voice-enforcement.